**Predict the outcome: four edits to MCP tunnel chart values**

Each edit below was proposed while adding an OAuth authorization server to a Helm-deployed MCP tunnel in Claude Enterprise. The proxy is the component whose routes lead to internal servers. Decide whether each edit is sound, then read the verdict.

**Edit 1.** The route `auth: https://sso.example.corp:8443` is added at the top level of the values file, on one of two clusters.

*Verdict:* It is in the wrong place and incomplete. Routes belong under `gateway.config.routes`, on each cluster that runs the stack, with automated sync off if Argo CD manages it. Also ask whether an OAuth-only address exists, because a route exposes each path on its host and port to Claude and to any process that can reach the proxy.

**Edit 2.** The server's certificate comes from a public certificate authority (CA), and a second `upstream` block is pasted below the existing one.

*Verdict:* The setting goes into the existing key, which all routes share:

```yaml
gateway:
  config:
    upstream:
      tls:
        include_system_cas: true
```

That value also covers a CA added to the proxy's image.

**Edit 3.** The certificate comes from a private CA that is not in the image, and the bundle named by `upstream.tls.ca_file` is overwritten with that CA alone.

*Verdict:* The setting is right, but the bundle mounted in the proxy's container must keep any CA it already held.

**Edit 4.** The server's address is outside the default RFC 1918 private ranges, so `upstream.allowed_ips` is set to one narrow range that covers it.

*Verdict:* A narrow range is correct, but the list replaces the default, so the other servers' ranges must be included. With the egress policy on, the top-level `networkPolicy.egress.mcpServers` behaves similarly. It needs the server too, and its first entry ends the rule allowing all pods in the release's namespace, so an empty list also needs the other servers.